**Q: Aren't Files and Skills still beta-only in the C# SDK? A colleague says we have to go through `client.Beta` for both.**

Your colleague's information is out of date. Version 12.41.0 (2026-08-19) of the Anthropic C# SDK brought the Files and Skills APIs to general availability (GA). The non-beta services are `client.Files` and `client.Skills`. The beta services `client.Beta.Files` and `client.Beta.Skills` remained, and version 12.44.0 (2026-08-27) switched them to the same shapes as the GA ones.

Version 12.41.0 also added the computer use and browser use toolsets, along with client helpers for accessing the workspace ID in response headers.